**Q: Steps for deploying a Voyage model on AWS?**

Voyage AI provides the embeddings in the Claude Cookbook guide "Retrieval augmented generation" (July 2, 2024). The Claude documentation used as that guide's knowledge base described deployment of a Voyage model through AWS Marketplace in this order:

1. Subscribe to the model on AWS Marketplace.
2. Select the model and agree to the terms.
3. Obtain the Product ARN for your region.
4. Create a JupyterLab space in SageMaker Studio.
5. Use Voyage's notebook to deploy the model with that ARN.

The ARN from step 3 is the value that the notebook needs in step 5. These steps describe the process as documented in July 2024.